**Where do I make an access key for the Compliance API, and will a single key work across all our linked orgs?**

In Claude Enterprise, go to Organization settings > API and click "+Create key" under Keys. How far the key reaches depends on who creates it. The Primary Owner can create a key covering every linked organization, while an Owner can create keys limited to their own organization. If you want one key to connect a security platform to all linked organizations, the Primary Owner has to create it. The Claude Compliance API also needs to be enabled first, which only the Primary Owner can do. Admins don't see this settings page at all.